After years of asking chatbots questions, a freelance bookkeeper still can't point to one part of her real work that they have changed. She would like to hear from someone who got past that stage.

Quentin Durr is such a person. He left an 18-year banking career to go all in at the growth systems company he co-founded, and he spoke with Anthropic during the Claude SMB Tour, the company's run of hands-on workshops for small business owners. He said: "I've used AI models for years, but it wasn't until skills and connectors came along that I found real use cases in my actual work." Lina Ochman, Anthropic's Head of U.S. SMB, quoted him in a September 2026 article, where she noted that many attendees used Claude chat daily but had never tried Claude Cowork, skills, or connectors.